**Q: I pass a `fallback_credit_token` on my batch items in Claude's beta Messages API, so I should get a `fallback_credit` outcome back for each one, correct?**

No. Batch items accept the token and ignore it, and they carry no outcome object.

The `fallback_credit` field belongs to the usage object `BetaMessageDeltaUsage` and is typed as `BetaFallbackCreditUsage` or null. It reports the outcome of the `fallback_credit_token` presented on the request. The field is present on every response to a non-batch request that carried a `fallback_credit_token`, in either redemption mode. In all other cases it is absent, which covers both batch items and requests that carried no token. To see an outcome, the token has to be sent on a non-batch request.